**I'm getting a branch ready for review. Can Claude Code's diff panel show the whole branch instead of just this session?**

Yes. With the diff panel open (`/diff` in fullscreen rendering, Claude Code v2.1.287 or later), press `Ctrl+X B` to change the comparison. It cycles through three options: this session's changes, your uncommitted changes as a single list, and everything since your branch split from the default branch. The third is the one you want. Claude Code saves your selection per repository, so each project keeps its own. If `Ctrl+X B` doesn't suit you, the key can be rebound through Claude Code's diff panel actions.